A client that displays the status of a background multi-agent job in Claude Managed Agents (beta) needs two kinds of information: what the job is, and which stage it has reached. Both come from the session's event stream. Progress through named stages like "Read the contracts" is reported by phase events. The name, the description, and the phases of the job, which is called a workflow run, appear at its start in the `workflow_run.created` event.